**Update Slack Channel (Claude Tag API, beta)**

```
POST /v1/organizations/claude_tag/slack_channels/{id}
```

Update Slack Channel changes the Claude Tag settings that a Slack channel stores, and the update is partial. Omitting a setting leaves it as it was. Sending a setting as null clears it, after which the channel inherits that setting. Should any one value be refused, none of the settings in the request is stored. Group direct messages take no settings, and an update aimed at one returns 400.